Lucía, the only sysadmin at a small design agency, turned on blocking for remote servers without a sandbox. A developer then started a session on a bare server with no complaint from Claude Desktop.

The key she set, `sshHostSandboxUnavailable` with `refuse`, acts only when the sandbox from her policy can't start, and her configuration asks for no sandbox at all. That happens when `allowedEgressHosts` contains `*` and `allowedWorkspaceFolders` is unset, so SSH Code sessions keep running. On a device configured only by the local configuration file, leaving `allowedEgressHosts` unset doesn't by itself turn the sandbox on either.

The network and filesystem sandbox comes from those two keys, so for `refuse` to matter her configuration has to ask for one. Both keys affect much more than SSH sessions, so Lucía reads their entries before changing them.